`--admin` is a flag of `ant auth login` in Claude's `ant` CLI that adds the `org:admin` scope to the scopes a sign-in already requests. Signing in with that scope requires the admin role. The flag is used in the sequence below, which changes environment variables and so belongs in a shell kept for administration.

```bash
# Note the active profile (marked with an asterisk):
ant profile list

unset ANTHROPIC_API_KEY

ant auth login --profile admin --admin
export ANTHROPIC_AUTH_TOKEN=$(ant auth print-credentials \
  --profile admin --access-token)
```